A garden-planning app has one module that fetches forecasts from a weather service with `httpx` and also sets up a Claude client with a custom timeout. Its author is upgrading the `anthropic` Python SDK to 1.x and would like the weather code left alone.

For a mixed module like this, the approach is to import both packages. Objects handed to the SDK come from `httpx2`, the fork of `httpx` that 1.x is built on, while calls to other services stay on `httpx`:

```python
import httpx
import httpx2
from anthropic import Anthropic

weather = httpx.Client()
client = Anthropic(timeout=httpx2.Timeout(60.0, connect=5.0))
```

Both packages then belong in the dependency list: `httpx2>=2.0` because it is imported directly, and `httpx` because the weather calls still use it.